`ClosedCaptionControllerEventListener` is the example class built in Step 1 of the Windows captions guide in the partner-built Zoom plugin for Claude. That step is titled "Implement the Caption Event Listener". The class derives publicly from `ZOOMSDK::IClosedCaptionControllerEvent`, the Zoom Meeting SDK's caption event interface, and overrides that interface's virtual callbacks. An excerpt of its header file follows.

```cpp
class ClosedCaptionControllerEventListener 
    : public ZOOMSDK::IClosedCaptionControllerEvent {
public:
    // Called when assigned to send closed captions
    virtual void onAssignedToSendCC(bool bAssigned) override;
};
```